**Planning, habits and ambition in AI Fluency for Scientists (beta)**

Claude Academy's AI Fluency for Scientists (beta) is a structured program of 40 lessons, 3 hours in total, that teaches scientists to approach their work in an AI-fluent way. It carries no completion badge. Three of its parts deal with how a scientist approaches AI in general: what to settle beforehand, how to work day to day, and how to respond as capabilities change.

"Lay the groundwork" covers the stage before any work reaches an AI. It asks the learner to develop a plan for collaborating with the AI and to decide what data feels comfortable to share. The learner leaves with an understanding of different ways to collaborate with AI and a set of rules for sharing.

"Build good habits for working with AI" turns to daily practice. Its starting claim is that the manner of working with an AI affects the result as much as the request does. It teaches seven habits, none tied to a particular task or tool, so they apply to any AI tool and not just to Claude. The habits produce better results and keep the scientist in control, with the thinking and the decisions still the scientist's own.

"Find the edge of Claude's evolving capabilities" responds to the fact that AI capabilities are advancing rapidly. Being truly AI literate under those conditions takes three things: staying adaptive, keeping an experimental mindset, and learning to think bigger about what is possible. The learner finishes this part with a first-hand sense of how far AI can go today, along with a more ambitious version of one of their own ideas.